**`user_location` and `max_content_tokens`: own value, caller's value, session value**

`user_location` on `web_search` localizes results, and `max_content_tokens` on `web_fetch` limits how much fetched page content enters the context. In a Claude Managed Agents (beta) multiagent session, each thread resolves them in this order:

1. The thread's own tool configuration, which wins whenever it sets the value.
2. The agent that called the thread's agent.
3. The current configuration of the agent that the session runs.

The first level that supplies a value decides it, and values from different levels are not blended.